The Anthropic PHP SDK, kept in the GitHub repository anthropics/anthropic-sdk-php, has a version 1. Upgrading to that version is covered by a migration guide published in the Claude API docs. The repository has its own short migration page, but it lists no upgrade steps and only links to the guide. A PHP developer who opens that page should follow the link to the Claude API docs for the instructions.